**Choosing the version behind a Claude Code model alias**

Aliases let users select a model family without remembering version numbers, but an admin or user may want to decide which version stands behind the short name. Claude Code offers one environment variable per alias for this. The `opus` alias follows `ANTHROPIC_DEFAULT_OPUS_MODEL`, `sonnet` follows `ANTHROPIC_DEFAULT_SONNET_MODEL`, `haiku` follows `ANTHROPIC_DEFAULT_HAIKU_MODEL`, and `fable` follows `ANTHROPIC_DEFAULT_FABLE_MODEL`. The version used by the default for an account type is governed by these same variables.